A sales operations lead wants a helper that drops customer contact details into whatever email a rep is writing in Zoom. She asks her developer whether the helper can do that from anywhere in the Zoom client.

It cannot, according to the Zoom Mail reference in the partner-built Zoom plugin for Claude (anthropics/knowledge-work-plugins repository). The reference says the mail features of the Zoom Apps SDK, installed from npm as `@zoom/appssdk`, work only in the Mail tab. Reps will have to be in that tab to use the helper. The developer can see where the app is running from the configuration response, whose `runningContext` will be "mailTab" in Zoom Mail:

```javascript
let sdk = window.zoomSdk;
const configResponse = await sdk.config({
  popout: true,
  capabilities: ['insertContentToMailActiveEditor'],
  version: '0.16'
});
console.log('Running in context:', configResponse.runningContext);
```

The reference warns against declaring `let zoomSdk`, which causes a redeclaration error because the SDK defines `window.zoomSdk` globally.